**Q: I just started using Claude for Teachers. What does the lesson differentiation skill actually do?**

It takes a lesson you already have and adapts it for students at three proficiency levels: below, at and above grade level. The skill is called `k12-lesson-differentiation`, and it covers four K-12 subjects: math, ELA, science and social studies.

It is one of four agent skills included with Claude for Teachers and published in Anthropic's GitHub repository anthropics/k12-teacher-skills. The other three are `k12-lesson-plan-creation`, which builds lesson plans, `k12-lesson-prep`, a prep partner for a lesson the teacher already has, and `k12-check-for-understanding`, which builds a short formative check for a math standard.